Working with raw media in the Zoom Video SDK for Windows involves six interfaces, as listed by the partner-built Zoom plugin in anthropics/knowledge-work-plugins. Raw video or share data has a pipe, `IZoomVideoSDKRawDataPipe`, and a sink, `IZoomVideoSDKRawDataPipeDelegate`. I420 YUV conversion is the role of `IYUVRawDataI420Converter`, and YUV processing data is represented by `YUVProcessDataI420`. YUV data in the I420 format is handled by `YUVRawDataI420`, while PCM 16-bit audio is handled by `AudioRawData`.